**Q: Should I page the network team the moment `doctor` prints `FAIL` for `auth` on our Claude Enterprise MCP tunnel client?**

Not on the first one. A deployment at Anthropic can cause a brief failure, so a single `auth` line that starts with `FAIL` may have nothing to do with your network. Run the same `doctor` command again before you do anything else.

A second `FAIL` is the point to investigate. Check the forward proxy's address that the tunnel client was given, check the forward proxy's settings, and look up the message in the tunnel client errors reference. After fixing the cause, run `doctor` once more. The check passes only when both `relay.anthropic.com` hostnames show an `auth` line that starts with `OK` and a `path` line that names the forward proxy.